Mercado Libre evaluated multiple AI providers, according to Anthropic's case study on the company. It was looking for one that could autonomously handle more of its operational burden and make its engineering team more effective. The company uses Claude Code for its most demanding workloads, which the case study lists as codebase migrations, automated code review and test generation, and also for individual developer productivity.